Computing, drawing and partitioning call for a blank surface, so space for math work is left unlined, and so are table cells, number lines and graphs that hold answers. Lines belong where a student composes sentences, which includes a written explanation in response to a math question. Younger writers are given more space, and ruled lines for K–5 serve as the rule of thumb. These are the writing room guidelines in `references/output.md`, the output contract of the Claude for Teachers skill `k12-lesson-plan-creation`.